`name`, `model` and `tools` are the arguments of a minimal `client.beta.agents.create` call for Claude Managed Agents in Python. The `tools` list holds an entry of type `agent_toolset_20260401`. The call returns a reusable, versioned agent whose `id` and `version` attributes are what a session later refers to. This example keeps both web tools disabled.

```python
agent = client.beta.agents.create(
    name="Coding Assistant",
    model="claude-opus-5-6",
    tools=[
        {
            "type": "agent_toolset_20260401",
            "default_config": {"enabled": True, "permission_policy": {"type": "auto"}},
            "configs": [
                {"name": "web_fetch", "enabled": False},
                {"name": "web_search", "enabled": False},
            ],
        },
    ],
)
print(agent.id, agent.version)
```